A new hire on a pet-grooming booking platform reads the worker's configuration and sees two credentials. She proposes merging them into one, since both seem to let the company's machines talk to Anthropic.

They are the two access credentials of a Claude Managed Agents self-hosted sandbox, where your worker polls Anthropic's queue and runs the agent's tools, and they differ in who creates them and how far they reach.

`ANTHROPIC_ENVIRONMENT_KEY` (`sk-ant-oat01-...`) is one you generate in the Console. Its scope is one environment's work queue, and you store and rotate it.

The work-item `secret`, exposed as `ANTHROPIC_WORK_SECRET`, is never generated by you. Anthropic issues it on each work item a worker claims, and it is valid for one session: posting that session's events and reading or writing its attached memory stores.

The platform therefore keeps both. The key serves the queue, and each secret goes only to the sandbox serving its session.